**Disabling tracing for a single Anthropic Java client**

An application with OpenTelemetry set up might keep one Claude API client whose calls it does not want traced, alongside another client that is traced. The Anthropic Java SDK supports this at the client level, so each client can be configured separately when it is built. Passing `false` to the builder's `openTelemetry` method produces the untraced one.

```java
var client = AnthropicOkHttpClient.fromEnv();
var quietClient = AnthropicOkHttpClient.builder()
    .fromEnv()
    .openTelemetry(false)
    .build();
```